Automatic courier selection goes by the name Smart Shipping in The Despatch Company's Voila API. It is one of three shipping workflows, alongside Manual Selection and Bulk Asynchronous processing, that a Claude marketplace plugin supports. Anyone who wants Claude's help with any of the three can install that plugin, which is called Voila API.